Critical and high-severity issues are the ones that cause a git commit to be blocked by the Opsera DevSecOps plugin. Its Claude plugin marketplace entry explains that staged changes are scanned automatically before each commit, with the aim of catching issues early. The part of the plugin that does this is called the pre-commit security gate.